Beating the unfixed `drop_block` run is not the quality bar for a preserved-thinking repair. That run, Arm 2, leaves history edits in place, so on a Claude API model such as Claude Fable 5.2 its conversations can lose the reasoning that follows each edit. The repaired harness is held against a different number: the score the eval already had for the original harness, matched within noise. In the three-arm protocol that number is the Arm 1 baseline, trustworthy as clean when the preserved-thinking check returned no 400s in the runs that produced it.